**Getting a validation report for a plugin marketplace**

Validating a plugin marketplace produces a `BetaPluginMarketplaceValidationReport`, and two POST endpoints return that type. One is /v1/organizations/plugin_marketplaces/validate_repository, for a repository, and the other is /v1/organizations/plugin_marketplaces/validate_archive, for an archive. The Anthropic Python SDK names its beta methods after the last path segment: `client.beta.organization.plugin_marketplaces.validate_repository(**params)` and `client.beta.organization.plugin_marketplaces.validate_archive(**params)`.

```python
# client: an SDK client; each dict: request parameters
report = client.beta.organization.plugin_marketplaces.validate_repository(**repository_params)
report = client.beta.organization.plugin_marketplaces.validate_archive(**archive_params)
```